Working a late shift at a hotel desk, Renée misses the NBA game she cared about. She wants the final score, how each player did, and when her team plays next.

Claude can answer all of that through its sports scores capability. Depending on the question, it can provide recent results, live scores, upcoming games, league standings and rankings, and detailed game stats, including box scores and player stats.

Two limits are worth knowing. Her coworker follows golf and NASCAR, and although Claude can look up both, detailed game stats are not available for either sport. Also, Renée should not expect a scoreboard graphic. Sports data is currently displayed as text on all platforms, not as a visual widget, so the answer is written out whether she asks on web, desktop or her phone.